**Does Claude for nonprofits only hook up to fundraising tools, or Slack and Google Drive too?**

It connects to both kinds. Alongside the nonprofit connectors for Benevity, Blackbaud and Candid, Claude for nonprofits can use additional connectors that include Microsoft 365, Gmail, Google Drive, Asana, Slack and HubSpot. A connector links Claude to an outside platform your organization uses.

Those six aren't the complete list. The connector directory shows all available connectors, so check there for any other tool your team relies on. Claude for nonprofits is offered on the Team and Enterprise plans.